**I'm new to self-hosted sandboxes in Claude Managed Agents. My agent has skills attached. How do those files get onto my machine, and do I have to make the scripts runnable?**

Anthropic stores the agent's skills, and they are copied into your sandbox for the session. Each one is downloaded into `{workdir}/skills/<name>/` before tool calls begin, so with a working directory of `/workspace` you will find them under `/workspace/skills/`. In the SDK, `AgentToolContext` (the context object used with the agent toolset) handles the download when you give it `client` and `session_id`.

Permissions depend on who downloads. The `ant` CLI and the SDK mark downloaded skill files executable automatically. If you implement the skills download yourself, setting those permissions is your job.